For the third time this week, Ben has typed out a request asking Claude Code to summarize the day's commits in a format he can read aloud to his team. He wonders whether such a small chore is worth automating.

By the rule of thumb for Claude Code skills, he is already overdue: make one the second time you type a multi-step prompt you have typed before. A skill is a reusable prompt, stored as a `SKILL.md` file in `.claude/skills/<name>/`, that runs as a slash command. The easiest way to get one is to have Claude build it, so Ben types:

```
make me a /standup skill that summarizes what I worked on today from git log
```

Tomorrow morning he runs `/standup` and skips the retyping.